`claude_project_document_uploaded`, `claude_project_document_viewed`, `claude_project_document_updated`, `claude_project_document_deleted`, `claude_project_document_access_failed` and `claude_project_document_deletion_failed` cover documents in Claude projects within the Compliance API feed (`GET /v1/compliance/activities`). The `updated` type means a document's content was replaced in place, and the two `failed` types mark a failed access attempt and a failed delete request. Project files have their own types: `claude_project_file_uploaded`, `claude_project_file_deleted`, `claude_project_file_access_failed` and `claude_project_file_deletion_failed`.